**I want to run cosign before upgrading our Claude Enterprise MCP tunnel stack. The registry is already allowed, so that should be all it needs?**

The registry is only half of it. cosign needs outbound access on TCP port 443 to two hosts: `us-docker.pkg.dev` and `tuf-repo-cdn.sigstore.dev`. The second is easy to miss, because no other part of the tunnel deployment uses it.

Both hosts are used during verification, which comes before an install or an upgrade of the tunnel stack. Also confirm what "the registry" means in your current rule. Helm, cluster nodes, and Docker can use your own registry mirror in place of `us-docker.pkg.dev`, so a rule written for them might name only the mirror.